Two tickets reached Pavel's help desk in the week after his team enabled a security check for user-added skills. One engineer's upload was refused outright. Another's skill was accepted but no longer worked as it had.

Both symptoms match known side effects of skill scanning in Claude Desktop on third-party (3P). While scanning is on, the app refuses skills and uploaded plugins that are outside its size and file type limits. For example, it doesn't save a skill that contains a `.git` folder, or a `.zip` file inside the upload. The first engineer should compare the upload with the limits and remove or shrink what falls outside them.

Claude Desktop also changes some characters in the skills and plugins that it accepts, which can break them. Pavel should consider that cause for the second ticket and warn users about both effects.